Linking a Claude Console organization to a Claude Max, Ultra, or Team plan is what starts the plan's included Claude API credits flowing. Once they arrive in that organization, a developer can use them to build and run their own applications and agents. Claude Platform doesn't require a payment method to be added for this.